**I want to audit every write Claude makes through the text editor tool. Which inputs mean a file changes?**

*Experienced with tool loops, new to `text_editor_20250728` on the Claude API.*

Switch on `tool_use.input.command`. Three of its four values modify files, and the fourth, `view`, only reads.

| `command` | Accompanying inputs |
|---|---|
| `create` | `path`, `file_text` |
| `str_replace` | `path`, `old_str`, `new_str` |
| `insert` | `path`, `insert_line`, `insert_text` |

`create` writes or overwrites a whole file, `str_replace` swaps exactly one occurrence of a string, and `insert` adds text after a given line. All three carry a `path`, which is untrusted model output. Resolve it to its canonical form and confirm that it lies inside a fixed project root before the command runs, and reject the request if it escapes.